Right after a first baseline run in `/claude-api build-eval`, no other variant exists to compare against. The report is still useful at that point: it lists every case in a table and lets the reader click through to transcripts, or follow trace-file links if the lite report builder was used. This pure eval viewer is how the claude-api skill's `report.html` renders with just one baseline variant on disk.